**First bot here, and I'm honestly not sure what "done" looks like. How do I know my Zoom Team Chat webhook is really wired up and working?**

Look for four signs. A webhook is an HTTP POST request that Zoom sends to your Bot Endpoint URL when an event happens, and the Team Chat webhook guide in the Zoom plugin (anthropics/knowledge-work-plugins) lists these success indicators:

1. Zoom successfully validates your endpoint URL.
2. The `bot_installed` event fires when you add the bot.
3. The `bot_notification` event fires when you use a slash command.
4. Button clicks trigger the `interactive_message_actions` event.

Zoom sends the validation request when you save the URL in Zoom Marketplace. The other three depend on something you do: add the bot to an account, type a slash command, and click a button in a chatbot message.